**Q: Anything Anthropic tried on its analytics agent that flopped?**

Anthropic's data team recommends keeping a short list of what didn't work, since negative results are cheap to record and stop the next person from re-running an experiment. Its June 3, 2026 article shares two entries from that list. One was stacking more rounds of doc refinement past a certain point: the team hit three consecutive net-negative iterations, with the docs getting longer, not better. The other was swapping the adversarial reviewer, which challenges the assumptions behind a potential final answer, to a cheaper model to cut latency. That change lost most of the accuracy wins for no real speedup.